**If a user's last message goes out at noon, when is the server's copy of that message thread actually gone?**

By 1 p.m. at the latest, provided nothing uses the thread after noon. A message thread (the beta `thread` field on the Messages API, header `message-threads-2026-08-12`) is deleted no more than 1 hour after its last use. It stops being usable much sooner, because it expires 5 minutes after its last request. While it exists, the API holds it in memory only, encrypted under a server-managed key, and never writes it to durable storage. There is no API to delete a thread early. That short, memory-only life does not make the feature eligible for ZDR (zero data retention): message threads are not ZDR eligible.